`resumption` is a Resumable Messages setting in Claude Platform, and turning it on rules out client-side fallback. The same goes for the automatic resume in the SDK helpers. Client-side fallback is beta middleware in the Claude SDKs (`BetaRefusalFallbackMiddleware` in Python) that retries a refused Messages API request on the models you list. It can't be combined with either of those two Resumable Messages setups, so check for both before adding it to a client.